**Claude called wait and another tool in one response. Still hold?**

*My async tool loop on the Claude Messages API holds every `wait` call until a background job finishes. Today Claude called `wait` alongside a quick tool, and everything sat there for minutes. I believed holding was always correct.*

Holding, which means leaving the wait call unanswered until a running call finishes or the time limit passes, suits a response whose only call is `wait`. When `wait` arrives with another tool call, answer all the calls immediately, the wait call included.

The stall you saw is the reason for the rule: a hold on `wait` delays the other tool's first result. Anthropic's example Python loop treats this as its own case. If late results from earlier calls happen to be ready, it sends them in that same message.